# Worked example: deleting a project in the new projects experience

An administrator at a Claude Enterprise organization is deleting a claude.ai project through the Compliance API. The project has `is_coordinated: true`, so it belongs to the new projects experience: one ongoing conversation in which Claude starts a thread per task, with remote sessions in place of chats.

**Scope of the delete.** Delete project will remove the project, its remote sessions, its attachments and the memory Claude keeps for it. Any session still running will stop. After success the API stops returning these items and the stored content is then erased, though some content can remain.

**Export.** She saves what she wants from three places: the project's sessions, its attachments and the owner's chats. For the chats she filters List chats by owner only, leaving out `project_ids[]`:

```bash
curl --fail-with-body -sS -G \
  "https://api.anthropic.com/v1/compliance/apps/chats" \
  --data-urlencode "user_ids[]=$OWNER_USER_ID" \
  -H "x-api-key: $ANTHROPIC_COMPLIANCE_ACCESS_KEY" \
  -H "anthropic-version: 2026-10-21"
```

The session list can omit some older sessions, which the delete may still remove.

**Delete.** Her call times out. Timeouts, like 429 and 5xx responses, fall under partial deletes and retries. A 403 would have pointed to organization settings, and a 409 to sessions blocking the delete.

**Confirm.** A 200 would have settled the matter. Lacking one, she calls Get project details with a key that has the read scope and covers the project's organization. The project comes back, so it is not deleted yet. A 404 would usually have meant it was gone, because List projects had returned it just before the delete. A 403, or a 404 without that prior read, would have shown nothing either way.